Lena, a technical writer, hit Enter on a long request in the Claude Code terminal, spotted a typo, and pressed `Esc` while her team's screening script was still running. She feared the paragraph was lost or already sent.

Her team's script is a `UserPromptSubmit` hook, which checks a prompt before Claude processes it. Pressing `Esc` or interrupting the session during that check stops it, and the prompt never reaches Claude. Text typed at the terminal goes back into the prompt input, so Lena can fix the typo and resend, and the hooks check it again at that point.

One timing case ends differently. If a hook blocks the prompt at the same moment she interrupts, the block stands: she sees that hook's block message, and her text does not return to the input.